`values.yaml` for the Claude Enterprise MCP tunnel Helm chart must contain each key only once. If a key appears twice, Helm keeps the last block alone and prints no warning about the one it dropped. New settings should therefore be merged under the key that already exists, such as `gateway`. To see every value that the chart offers, run `helm show values` with the chart address used for installation.